# Worked example: reading a List Events response field by field

A support agent built on the Claude Managed Agents beta has handled a question about an order. Calling `GET /v1/sessions/{session_id}/events` for that session returns status 200 and this body:

```json
{
  "data": [
    {
      "id": "sevt_011CZkZGPp1iBcp4kaQSihUm",
      "content": [
        {
          "text": "Where is my order #1234?",
          "type": "text"
        }
      ],
      "type": "user.message",
      "processed_at": "2026-03-15T10:00:00Z"
    },
    {
      "id": "sevt_011CZkZHPq1jCdq5mbRTjiVn",
      "content": [
        {
          "text": "Let me look up order #1234 for you.",
          "type": "text"
        }
      ],
      "processed_at": "2026-03-15T10:00:00Z",
      "type": "agent.message"
    }
  ],
  "next_page": "page_MjAyNS0wNS0xNFQwMDowMDowMFo="
}
```

The top level has two keys here. `data` is the array of session events, and `next_page` is the pagination cursor.

The first event is the customer's question. Its `type` is `"user.message"`, its `id` is `sevt_011CZkZGPp1iBcp4kaQSihUm`, and `processed_at` is `"2026-03-15T10:00:00Z"`. The wording itself is one level down: `content` is an array of blocks, and the single text block holds "Where is my order #1234?".

The second event is the agent's answer, with `type` set to `"agent.message"`. It has the same four fields as the question, and its `content` array holds a text block with "Let me look up order #1234 for you." The value of `type` tells a reader who spoke.

Because `next_page` is a string, this page is not the end of the listing. To fetch the next page, repeat the request with that string as the `page` query parameter. The cursor is opaque, which means that a client passes it back unchanged and does not decode or construct it. When `next_page` is null, no results remain.